A developer at a tutoring company wants a tool attached to certain Zoom lessons and removed again when a lesson no longer needs it. In the Zoom Meetings API, this falls under the In-Meeting Apps tag, which the meetings endpoint inventory of the partner-built Zoom plugin for Claude (in `anthropics/knowledge-work-plugins`) lists with exactly two operations. Both share one path, and the HTTP method decides the action:

```
POST   https://api.zoom.us/v2/meetings/{meetingId}/open_apps
DELETE https://api.zoom.us/v2/meetings/{meetingId}/open_apps
```

`POST` adds a meeting app and carries the operation ID `meetingAppAdd`. `DELETE` deletes a meeting app and is named `meetingAppDelete`. The path segment is `open_apps`, and the only placeholder to fill in is the lesson's `meetingId`. The inventory mirrors Zoom's official API Hub OpenAPI document and advises checking the operation page there for exact scopes.